An on-call engineer worries that a meeting bot which loses its connection will keep trying to get back in forever, with nobody told that it failed. He wants a clear stopping point and an alert.

The `handleDisconnection` function in the Zoom plugin's example Meeting SDK bot for Linux provides both. Each disconnection increments `reconnectionAttempt` and logs the error code with the attempt count. Once the counter reaches `config.reconnect_max_attempts`, the bot gives up:

```cpp
reconnectionAttempt++;

if (reconnectionAttempt >= config.reconnect_max_attempts) {
    cerr << "[RECONNECT] Giving up after " 
         << reconnectionAttempt << " attempts" << endl;
    cleanup();
    notifyFailure("Max reconnection attempts exceeded");
    return;
}
```

At the limit it calls `cleanup()`, then `notifyFailure("Max reconnection attempts exceeded")`, and returns without scheduling another try. Because the comparison is `>=` and happens after the increment, the disconnection that brings the counter to the maximum ends the retries.